At a community theater, volunteers share the box-office computer to manage shifts. One begins attaching a Claude account to her profile, steps away, and another volunteer logs in before the browser returns.

Adding Sign in with Claude (beta) to a logged-in account checks the account twice. The `POST` form that starts the sign-in carries the account's ID. When the form arrives, the server continues only if that ID matches the account logged in to this browser's session. It then stores the session's account ID on the server with `state`, `nonce` and the code verifier.

The second check comes before Step 3, where the callback's one-time code is exchanged for an ID token. The stored account must still be the one logged in to this browser's session. If it isn't, or if no one is logged in, the server redirects to an error page and doesn't exchange the code.